Five analysts at a research firm have waited weeks for a data tool to be connected to Claude. Amara, the operations lead, sees her approval call fail and plans to ask an owner to switch the tool on by hand.

That plan fails if the Admin API's Approve Connector Request endpoint (`POST /v1/organizations/connector_requests/{directory_connector_id}/approve`) returned HTTP 400 with error code `connector_unavailable`. The code means the connector cannot be enabled for the organization through the API or in claude.ai, for example because the connector directory no longer lists it or does not offer it to the organization.

Amara should deny the Connector Request, the object that gathers members' requests for that connector, so the waiting analysts are answered. The endpoint is part of the beta Connectors API (`anthropic-beta: ce-connectors-2026-09-16`), available only to Claude Enterprise organizations without HIPAA readiness enabled.